**Managed Agents advisor: where's `max_uses`? And why does my parser never see `advisor_tool_result`?**

Both belong to the Messages API's beta advisor tool, and the advisor in Claude Managed Agents works differently. It is configured through the `advisor` member of the agent's `multiagent` block (`{"type": "enabled", "model": ...}`), and it has no `max_uses`, `max_tokens` or `caching` options, so there is nothing to port for those three.

Delivery differs as well. A Managed Agents session sends the advice as thread events on the session's event stream. It does not produce `advisor_tool_result` blocks, so a parser waiting for that block type will never match. Have your code watch the thread events on the event stream instead.